# Building an eval runner once instead of twice

Teams measure a Claude-powered application because something is about to change: a new model, a rewritten prompt, an added tool. The first measurement, called the baseline, is therefore seldom the last. A second version of the app, a variant named `v1` or `v2`, soon has to pass through the same inputs and the same grader. Repeating that cycle is called hillclimbing, and the runner (the script that executes the app on each input and grades the output) should be ready for it from the start.

The Claude API skill's `/claude-api build-eval` workflow handles a project with no runner by copying `shared/evals/report/runner-scaffold.mjs` into the repository. Three functions are left open for the application: `loadCases`, `runCase` and `gradeCase`. They line up with the three parts of any eval, namely the inputs, the way to run the app, and the way to grade a result.

Everything around those functions is already shaped for hillclimbing:

- filenames that carry the repetition number, with resume
- handling of a frozen pairwise reference
- `_state.json` treated as read-only
- backoff with jitter
- a wall-clock ceiling for each case
- an assertion on the served model
- a harness-integrity gate
- a failure sidecar

With these in place, adding `v2` costs one flag and no refactor.

None of this is an argument for discarding working code. When the project has its own eval runner, the workflow keeps it. The obligation that comes with keeping it is a check, done before the hillclimb loop starts, that the runner has the same properties as the list above.